The Field Classification Guide is a reference file belonging to the instrument-data-to-allotrope skill in Anthropic's bio-research plugin, which lives in the GitHub repository anthropics/knowledge-work-plugins. Its path there is `bio-research/skills/instrument-data-to-allotrope/references/field_classification_guide.md`. The guide helps classify the fields of instrument data into the correct document locations of the Allotrope Simple Model (ASM), and it is meant to be used when raw instrument output is being mapped to the ASM structure.